**We run long Managed Agents jobs. Is `auto` basically a human review step that fires less often?**

No, `auto` isn't a human checkpoint. In Claude Managed Agents (beta), this permission policy has the server check each tool call and then allow it, deny it, or pause it for approval. It suits long runs, where no person could approve every call. When someone must review a tool's calls before they run, set `always_ask` on that tool.

Combine `auto` with four other controls:

- limited networking
- a key with narrow permissions
- a budget
- an alert on idle sessions

The alert is useful because a session paused for approval waits indefinitely.